# Code review: request body for a Claude API telemetry destination

The change below builds the body for `POST /v1/organizations/telemetry_destinations`, the beta Claude API endpoint that registers an OpenTelemetry collector for an organization.

```json
{
  "endpoint_url": "https://203.0.113.7:4318/v1/traces?team=ml",
  "workspaces": { "type": "all" },
  "headers": {
    "authorization": "Bearer <collector-token> ",
    "Authorization": "Bearer <other-token>",
    "content_type": "application/json",
    "user-agent": "exporter"
  }
}
```

**URL host and port.** `endpoint_url` must name a host by hostname over `https`, so the IP address has to go. Port 4318 is not accepted either; 443 is the only port allowed when one is given.

**URL tail.** The `?team=ml` query string is forbidden, as are fragments and embedded username and password. Drop `/v1/traces` too, because the API appends it on delivery when `traces.endpoint_url` is unset. A prefix like `/otlp` could stay.

**Duplicate names.** `authorization` and `Authorization` differ only in case, which two header names may not do.

**Trailing space.** The first token ends with a space. Values are printable ASCII, at most 4,096 characters, and cannot start or finish with a space. The other limits are met: 20 headers, 128 characters per name, and 16,384 bytes for names and values combined.

**Reserved names.** `user-agent` is reserved, like `host` and `cookie`. So are names beginning with `content-`, `proxy-`, `x-forwarded-` or `anthropic-`. The underscore in `content_type` does not avoid the check, since `_` is treated as `-`.

Corrected body:

```json
{
  "endpoint_url": "https://gateway.example.com",
  "workspaces": { "type": "all" },
  "headers": { "authorization": "Bearer <collector-token>" }
}
```